The `breakdown-diagnosis` skill in Claude for Manufacturing states its premise directly: "the largest component of MTTR is usually not the repair, it is working out what is wrong." MTTR stands for mean time to repair. The skill adds that a technician has five sources of evidence available and time to assemble none of them, and it describes that gap as the thing it exists to fill.